# Letting teammates use a self-hosted Claude Managed Agents server that runs under Docker Compose

You run self-hosted Claude Managed Agents, where your organization operates the server, its database, and the sandboxes, on one Docker host. It works from that host, and now colleagues need it. Go through these steps in order.

1. **Check the Docker Engine version.** Run 28.3.3 or later. The Compose stack publishes port 8400 on the host's loopback address, `127.0.0.1`, and under some earlier releases machines on the host's local network can reach a port published on loopback.

2. **Choose the right setting for the address.** The server takes all API requests on a single address and port. Its default, `127.0.0.1:8400`, can be reached only from the same machine, and the `server.addr` setting changes it. To change where the Compose stack publishes the port on the Docker host, set `CMA_PUBLISH_ADDRESS` in `.env`.

3. **Decide about the console.** The console is a webpage that the server serves by default on the same address and port as the API, so widening access to the API widens access to the page. Loading it takes no credential. Every action in it requires a sign-in through your identity provider. If nobody needs the page, turn it off.

4. **Treat metrics as a separate door.** Besides the API port, the server has two further listeners, the Prometheus metrics endpoint and the listener for the egress gateway (an optional proxy between sandboxes and the internet). Each stays closed until you enable it. With `OTEL_METRICS_EXPORTER` set to `prometheus` and no address set, the metrics endpoint listens on `localhost:9464`, which only the same machine can reach. It asks for no credential, so its listening address determines who can read it.